People who were unable to install a desktop app gained a way to hand tasks to Claude when Claude Cowork came to web and mobile on July 7, 2026. For those who also want Claude to use their local files and browser, the place to go remains the Claude desktop app, which Anthropic describes as the full Cowork experience.